**Workplace connectors and custom connectors in Claude**

Workplace and productivity connectors are included in Claude alongside the scientific and clinical connectors of Claude for Life Sciences. They cover platforms such as Microsoft 365, Gmail, Google Drive, Box, Databricks and Slack, among many more. Custom connectors go further: users can add them to connect Claude directly to the tools and data sources that matter most to their workflows.